Access Transparency, the Compliance API record of access to your data by Anthropic personnel, can leave a lasting gap in a workspace that already carries traffic. For platforms offering Enterprise Frontier Safeguards (EFS), requests sent soon after it turns on can remain uncovered for as long as they're kept. Moving the traffic to a new workspace avoids that lasting gap. This applies on Claude Platform, Claude Platform on AWS, and Claude Models on Google Cloud (Anthropic managed).